Reading a tool call's arguments as structured data before the `tool_use` block has finished streaming is possible with the Claude Messages API, though the raw `input_json_delta` events offer only partial JSON strings. A developer who collects those strings can feed them to a library that does partial JSON parsing, Pydantic being one example. A developer working in Python or TypeScript can get the parsed `input` step by step from the streaming helpers of Anthropic's SDK for that language. Running the tool still waits for the stop reason `tool_use`.